**`session.start({ sdkToken: token })`**

`session.start` begins a customer's Zoom Cobrowse session. It is called on the session object that `ZoomCobrowseSDK.init` passes to its callback, and it takes an object whose `sdkToken` field holds a JSON Web Token (JWT). According to the Cobrowse get-started guide in the partner-built Zoom plugin for Claude, the page first fetches that JWT from the developer's own token server and then makes the call.

```javascript
// token: JWT fetched from your token server
session.start({ sdkToken: token });
```